**Q: I thought sox-testing in the Finance plugin for Claude was only for the annual SOX cycle. We test quarterly, so is it no use to us?**

It fits your schedule. The `sox-testing` skill in the Finance plugin for Claude is used when planning quarterly or annual SOX (Sarbanes-Oxley) 404 testing. The skill generates SOX sample selections, testing workpapers and control assessments. It is also used when pulling a sample for a control, such as revenue, P2P (procure-to-pay), ITGC (IT general controls) or close. Its outputs, like all of the plugin's, should be reviewed by qualified financial professionals before use in reporting or filings.